Step 4 of the cash-flow-snapshot skill, part of Anthropic's Small Business plugin, produces a 30/60/90-day forecast. The skill's worked example lays it out as a table with three windows: 0–30, 31–60 and 61–90 days. Each row has columns for expected inflows, expected outflows, net, and a low and a high figure. In the sample data, the 31–60 day window shows USD 6,000 in, USD 3,680 out and a net of +USD 2,320.